**Q: Got a `memory_store.created` webhook from Managed Agents for a store that none of our code created. Should I be worried?**

There is a normal explanation. In Claude Managed Agents, `memory_store.created` fires in two situations: when you create a memory store, and when an Anthropic-operated process clones one of your stores. A handler that matches every such event against your own create calls will sometimes find no match, so let it handle that case. The payload holds only the type and resource IDs, and fetching the store shows its current state.

The archival event is narrower. `memory_store.archived` fires when a store is archived, but archiving a store that is already archived emits nothing. Code that repeats an archive call should not wait for a second notification.